**Review notes: hand-built IAM roles for EFS customer-owned storage**

A developer recreated Anthropic's access roles for an Amazon S3 bucket using the **Your own tooling** option in the Claude Console. The bucket is for Enterprise Frontier Safeguards (EFS, in beta) customer-owned storage, which holds Sealed Safety Data in the customer's account. A reviewer compared the result with the CloudFormation template.

**Trust policies were trimmed.** The developer removed the source identity requirement. Restore it: the external ID, set to the value shown under **Your own tooling**, is the only thing to edit in a trust policy. Each role trusts only roles in account `804820989669` named with the `anthropic-storage-broker-` prefix, within Anthropic's AWS organization, carrying the external ID and a source identity from that role's permitted set.

**The review role has the wrong prefix.** It should trust `anthropic-review-broker-` names.

**Template references remain in the permissions.** Replace them with the team's own values, including the region and the KMS key ARN.

**Key permissions were made identical across roles.** They should differ:

- `ingest`, which writes Sealed Safety Data under `slab/` and `media/`, gets `kms:GenerateDataKey` and `kms:Decrypt`.
- `read`, which reads and lists `slab/`, `media/`, and `slab-manifest/`, gets just `kms:Decrypt`.
- `media-erasure` gets nothing on the key. It only lists `media/` and permanently deletes object versions under it.
- `verify` gets `kms:GenerateDataKey`, `kms:Decrypt`, and `kms:DescribeKey`. It writes, reads, and deletes test objects and versions under `verify/`, lists versions there, reads the bucket's configuration, and lists `inventory/` and reads its report manifests.

The reviewer asked for each role to be recopied from the template.